**Why a ZDR organization still has separate chat and Cowork**

Members of a Claude organization that uses zero data retention (ZDR) continue to work with chat and Cowork as two separate experiences. The new unified Claude experience, which merges them into a single conversation for Team plans, is not yet offered under ZDR. Owners have no way to opt in, because in a ZDR organization they can't turn on the setting that controls it, Chat and Cowork unified.